Verified is a developer tier shown on plugin listings in the Claude marketplace. It means that the plugin comes from a developer whose identity Anthropic has verified. Hookify, the plugin in the Claude settings category for creating custom behavioral guardrails with simple markdown files, is one plugin whose listing carries this tier.